**Q: I'm a junior associate who does both EU work and US state court motions. Where can Claude pull case law from?**

A: Anthropic's article "Claude for the legal industry" lists three MCP connectors for legal research and case law. Legal Data Hunter covers 31M+ documents from 160+ jurisdictions, including EU consolidated law, case law from supreme and constitutional courts, and official doctrine. Trellis, which the article calls the largest state trial-court dataset in the US, supplies dockets, rulings, verdicts and filings for judge and opposing-counsel analytics and motion drafting. Midpage connects Claude to a case law database for complex legal research, opinion review and work product, with everything hyperlinked to real sources for easy verification.